**The "Single loop plan" in single-agent-loop-kit**

The GitHub repository anthropics/single-agent-loop-kit includes a support-desk example, built around a made-up retailer whose system has a router and several subagents. The file `examples/support-desk/example-run/plan/PLAN.md`, titled "Single loop plan", is what an audit dated 2026-10-08 wrote about that system. It holds a verdict for each subagent, the eval and the worklist. The measured results were taken out after the run, and the example-run README has the command that prints them from the recorded logs.

Every agent receives exactly one of five verdicts: main, merge, fold, as-tool or keep. Each row of the verdict table also carries a one-sentence reason, evidence drawn from code lines or traces, and a confidence level. Two status boxes sit above the table, both ticked. The first records that the verdicts were agreed with the person at the end of step 0. The second records that the main eval was agreed and the baseline measured at the end of step 1. A new session resumes at the first unticked status box, and after that at the first unticked worklist item.

Two rows show how far apart the verdicts can be. The router was marked "main" with high confidence: it sees every request and already writes the final reply, so it becomes the single loop. The claims subagent was marked "keep", also with high confidence. In the example, an outside insurer called Harbor Mutual owns the claims prompt and requires the claim record to be the customer's own conversation with its agent, and that agent is multi-turn with the user. The plan therefore leaves the claims prompt untouched, and `handoff_to_claims` and `ClaimsSession` stay in the code.